**Worked Example: A Team Revises a Report with Docfarm**

Suppose a consultant has a findings report hosted through Docfarm, the Claude marketplace plugin for sharing and collaborating on documents built with AI, and wants two colleagues to help finish it.

She begins by enriching the report. Docfarm lets users pull data directly into their docs from Notion, Google Drive, Dropbox, Granola, Wispr Flow or other places, so she brings in notes kept in Notion.

Next she invites the colleagues by email. Invited teammates can view, comment on or edit a document, and they can do so from any AI agent they use. The plugin's collaboration tools are `invite_collaborator`, `list_shared_with_me`, `read_shared_doc` and `propose_edit`. Two further tools, `draft_followup` and `whats_possible`, are also provided.

When she wants to rewrite a paragraph herself, she edits the hosted report inside Claude, and according to Docfarm's listing the update goes live instantly. The tools for editing and managing documents are `get_doc_html`, `patch_doc`, `patch_doc_batch`, `update_doc_settings`, `list_docs`, `rename_doc`, `duplicate_doc` and `delete_doc`.

Finally, she considers access to the finished report. Docfarm offers two kinds of protection for a document: the owner can set a password, or can require readers to supply their names. She chooses to require names.